**Catching overdue and at-risk work on a schedule**

Suppose you want pending items looked over at set intervals, with anything late or at risk flagged and any meaningful patterns brought to the team's notice. Claude can do that review on a schedule of your choosing and post what it finds in the channel, with no one tagging it each time. Among the routines of Claude Tag, its scheduled recurring tasks, this type is the regular check.